A developer tags product reviews for an online marketplace with Claude Haiku 5.5 and summarizes them with Claude Sonnet 5.6. Reviews now arrive in many languages, and she wants to know how wide the spread between languages is for each model.

Anthropic publishes zero-shot scores on Global-MMLU, which extends the MMLU test set to 42 languages. Each figure is a percentage of the model's own English score, obtained with adaptive thinking at `max` effort. Among the non-English languages reported, Claude Sonnet 5.6 runs from 95.0% in Yoruba up to 99.2% in Spanish. Claude Haiku 5.5 runs from 87.0% in Yoruba up to 98.1%, a value shared by Spanish and Brazilian Portuguese.

These ranges compare languages within each model and are no basis for ranking the two. She should test both steps on reviews in the languages that her marketplace receives.